**Q: Can Botify MCP show which of my pages AI bots get to? I assume it draws on log files for that.**

A: Yes, log files are one of three data sources that it names. Botify MCP is the Claude marketplace plugin that brings your GEO and SEO data from Botify into Claude, and its listing says that you can check which pages AI bots reach by using your crawler, your log files and your Google Search Console data. In the listing's words: "Check which pages AI bots reach with your crawler, log files, and Google Search Console data". So alongside the logs, the check also draws on crawler data and Google Search Console data.